A product lead at a small software company has an AI assistant that is about to reach paying customers, and requests are arriving from every direction to make it do more. Engineering can now ship quickly, so capacity no longer settles the question. He wants to know how another team handled that pressure.

Rocket Money faced a similar moment with Rowan, its text-message financial agent built on Claude. Anthropic's case study reports that the team's monthly code commits rose from 11 in December 2025 to 128 in July 2026, giving it room to expand what Rowan can do. As Rowan began its phased private rollout, the team said the discipline was staying focused rather than saying yes to everything. Aaron Dignan, Rocket Money's VP of Product & AI, tied that focus to one subject, saying Rowan "will continue to think about one thing: money."